# Comparison: Four Errors Around URLs, Media and Web Tools in the Claude Messages API

A request to `POST /v1/messages` can reach outside content through image and document URLs, through web search and web fetch tools, and through `mcp_servers`. Four HTTP 400 codes in `error.details.error_code` tell apart where things went wrong.

| Code | Where the problem is | Field to read | What to do |
|---|---|---|---|
| `organization_url_fetch_disabled` | The organization | None stated | Do not use the features that were turned off |
| `domain_not_allowed` | A tool's `allowed_domains` | `domains` | Remove those entries, then retry |
| `media_download_failed` | The download | `paths` | Fix the URL, send content another way, or remove the block |
| `media_processing_failed` | The file's content | `paths` | Replace or remove the block, then retry |

The broadest is `organization_url_fetch_disabled`. Anthropic has turned off three things for the organization: URL image and document sources, the `web_fetch` tool, and `mcp_servers`. The request cannot use any of them.

A narrower case is `domain_not_allowed`, where the `allowed_domains` list of a web search or web fetch tool contains a domain that these tools aren't allowed to use for this request.

The two media codes differ in what failed. With `media_download_failed`, images or documents could not be fetched from their URLs, and repeating the same request is not expected to help. With `media_processing_failed`, the content is corrupt, is the wrong kind of file for its block, or cannot be rendered. Token counting reports this second error partially for PDFs, since it stops at the first failing PDF and lists that block alone.